**Q: Two startup error counters on the Claude Code self-hosted runner, `session_init_errors_total` and `session_start_hook_errors_total`. Same thing?**

No, they count different units. `claude_code_self_hosted_runner_session_init_errors_total` counts sessions that failed before reaching init. Causes are a checkout hook failure, git prep, a token issue, or the session's child process crashing before init.

`claude_code_self_hosted_runner_session_start_hook_errors_total` counts `SessionStart` hooks that reported an error outcome, adding one for each failing hook execution. So the first counter tracks sessions and the second tracks hook runs. A broken checkout hook shows up in the init counter. Both are Prometheus series on the runner's `GET /metrics` endpoint, in self-hosted environments, which are in public beta on Team and Enterprise plans.